Zero Data Retention (ZDR) eligibility for Claude's web search tool has two qualifications. First, restrictions apply to Covered Models. Second, `web_search_20260209` and later versions are by default not eligible for Legacy ZDR, EFS ZDR or HIPAA readiness, because they use dynamic filtering, in which code filters search results before they reach the context window. Dynamic filtering is turned off by setting `"allowed_callers": ["direct"]` on the tool.